A skeptical buyer asks an AI vendor whether it actually uses its own products. ChatPlace's CEO, Ilia Pankratov, answered that in Anthropic's case study: "We built the tools, and we run on them ourselves." ChatPlace, which sells AI tools to Instagram creators, reported engineering velocity roughly 3x faster, with Claude Code working across architecture, code generation, debugging and documentation. Its marketing team uses Virale, the company's content agent, to produce ChatPlace's own content. Customer support runs on Claude connected to the live backend.